Grid-level settings are those that an owner stored on a Slack Enterprise Grid itself, the grouping of several workspaces under one company. In the Claude Tag API (beta, Claude Enterprise organizations only), a channel stored under the Grid's ID inherits them. The setting's source, which names where the value comes from, reports them as a `slack_workspace`. That label doesn't make the source readable: Get Slack Workspace returns `404` for the source's ID. Look for these settings in claude.ai.